**Two scripts on the same thread both call `bash`, and one seems to queue behind the other. Bug?**

That's expected. In a Claude Managed Agents cloud environment with async tools, all the scripts that the agent starts on a thread share that thread's shell, so a `bash` call can wait for the running one to end.

Sharing has a second effect. The working directory and environment variables can carry over from one call to the next, even across scripts, so a `cd` or an `export` in one script may be visible in the other. Don't build on that, because the shell can restart at any time. Have each command set the directory and variables that it needs.